Plaid, the network that Claude's Personal Finance uses to connect banks, opens in a different place on each platform: a new window on the web, the default browser on Claude Desktop, inside the app on iOS, and a browser tab on Android. The user should finish within 10 minutes and then return to Claude right away. Transactions can take a few minutes to sync afterward. Personal Finance is in beta on Pro, Max, and Ultra plans in the US only.